Agent Platform hosts serve Claude Models on Google Cloud (Google managed), the offering that has global, multi-region and regional endpoints. Its requests go to one of these:

```text
aiplatform.googleapis.com
aiplatform.us.rep.googleapis.com
aiplatform.eu.rep.googleapis.com
{region}-aiplatform.googleapis.com
```

The sibling offering, Claude Models on Google Cloud (Anthropic managed), uses the location `global`.